A safety trainer at a logistics company runs sessions where half the staff sit in the break room and the rest dial in from other depots. He notices that the remote group rarely speaks up, and he wants both groups to take part in the same activities at the same time.

Menti, the Mentimeter plugin in the Claude marketplace, is built for this kind of audience. According to Mentimeter's listing, Menti presentations engage people online or in person through four kinds of interaction: real-time polls, live quizzes, Q&As and word clouds. Participants join from their phone or laptop, where they answer questions, share ideas and contribute in the moment. Staff in the room can respond on their phones while remote staff use laptops, and the trainer can check understanding with a live quiz.